**Sessions with very long tool lists on a self-hosted runner**

Sessions that have very long tool lists began starting differently on the Claude Code self-hosted runner on December 9, 2026, the date of version 2.1.341. Operators who use a wrapper script have two things to check. The Claude Code version that it starts has to be 2.1.341 or newer, and it has to pass on `CLAUDE_CONFIG_DIR`, `--sdk-url` and `--session-args-file`.